A buy-side analyst has two questions about a newly covered stock: what will make the business bigger, and how the author arrived at the target price. Two sections in Task 5 (Report Assembly) of the initiating-coverage skill answer them, each 800-1,200 words. The skill is in the equity-research plugin of Anthropic's anthropics/financial-services repository. For Growth Drivers, Claude is told to cover 3-5 key drivers with quantified opportunities, give a timeline and milestones, and cite evidence from the financial model. For Valuation Methodology, it explains the DCF (discounted cash flow) analysis with its assumptions and the rationale for the comparable companies. Precedent transactions are covered only if applicable. The section then gives the reconciliation and weighting of the methods and the derivation of the price target.